An engineering help tool gives every user the same system prompt and wants it in the Claude prompt cache ahead of their arrival. With the Anthropic Python SDK, one call to `claude-opus-5-6` with no output budget handles it:

```python
client = anthropic.Anthropic()

prewarm = client.messages.create(
    model="claude-opus-5-6",
    max_tokens=0,
    system=[{"type": "text",
             "text": "You are an expert software engineer...",
             "cache_control": {"type": "ephemeral"}}],
    messages=[{"role": "user", "content": "warmup"}],
)
```

Afterward `prewarm.content` is `[]` and `prewarm.stop_reason` is `"max_tokens"`. This pattern, a `messages.create` call with `max_tokens=0` and the breakpoint on the system text, is cache pre-warming.